Dozens of modules that say `import httpx` can all receive the fork `httpx2` without a single import line being edited. The `anthropic` Python SDK 1.x runs on `httpx2`, so objects such as timeouts, transports and clients handed to it must come from that package. A process-wide switch covers this, also pointing `httpcore` at `httpcore2`, provided that the code is an application and that the switch happens before either old module is first imported. That switch is `httpx2.alias_httpx()`.

```python
import httpx2

httpx2.alias_httpx()  # httpx -> httpx2, httpcore -> httpcore2
```